Tests and proofs of concept (POCs) with several chatbot providers left a Korean home shopping company "quite disappointed" before it settled on a solution for communication between its quality assurance team and its partners. What solved the problems others couldn't, by the company's account, was the accuracy and flexibility of the messaging platform Sendbird, paired with Claude. That assessment comes from Oh Ju-young of Lotte Homeshopping, quoted in Anthropic's case study of the company.